Six Opus versions, three Fable versions and three Mythos versions are valid advisors for one small executor in the beta advisor tool, where the executor does the task and the advisor supplies guidance. The Opus choices are `claude-opus-4-6`, `claude-opus-4-7`, `claude-opus-4-8`, `claude-opus-5`, `claude-opus-5-5` and `claude-opus-5-6`. Fable contributes `claude-fable-5`, `claude-fable-5-1` and `claude-fable-5-2`, and Mythos contributes `claude-mythos-5`, `claude-mythos-5-1` and `claude-mythos-5-2`. Any of these twelve forms a valid pair with Claude Haiku 4.5 as the executor.